Whether an organization can remove a Connector Request Block through the Claude API depends on what kind of organization it is. A Claude Enterprise organization can, unless it has HIPAA readiness enabled. A Claude Platform (Claude Console) organization cannot. These limits come from the Connectors API, which is in beta and is the API that Delete Connector Request Block belongs to. That endpoint, `DELETE /v1/organizations/connector_request_blocks/{directory_connector_id}`, lets members ask for a blocked directory connector again.